# Reading the outcome of a Claude fast mode request

Fast mode runs a supported Claude model with a faster inference configuration, producing up to 2.5x higher output tokens per second at premium pricing. In the Claude Messages API you ask for it with `speed: "fast"`. The response then reports how the request actually ran: its `usage` object carries a `speed` field whose value is either `"fast"` or `"standard"`.

With the Python SDK, the field is an attribute of `response.usage`:

```python
import anthropic

client = anthropic.Anthropic()

response = client.messages.create(
    model="claude-opus-5-5",
    max_tokens=1024,
    speed="fast",
    messages=[{"role": "user", "content": "Hello"}],
)

print(response.usage.speed)  # "fast" or "standard"
```

A request that asks for fast speed can end in four ways.

First, the model supports fast mode, as Claude Opus 5.5 does on the Claude API, and the request runs at fast speed. Here `usage.speed` reads `"fast"`.

Second, the model has no fast mode support. The API answers with an error rather than a message.

Third, the request goes beyond what fast mode can serve: its rate limits, its ramp limits (which can apply after a sharp increase in usage), or its capacity. The result is a `429` or `529` error.

Fourth, there is an exception for Claude Opus 4.6. That model does not support fast mode, yet a `speed: "fast"` request that includes the `fast-mode-2026-02-01` beta header does not fail. It completes at standard speed, and `usage.speed` reads `"standard"`. This exception does not extend to Claude Models on Google Cloud (Anthropic managed), where the same request returns a `400` error whether or not it has the header.

The Claude Opus 4.6 case shows why the field is useful: a successful response to a fast request may still have run at standard speed.